**Q: Does resuming only work for dropped connections? I'm fairly new and run Claude Opus 4.5, and what I mostly see are timeouts halfway through a long streamed translation.**

Timeouts qualify too. For Claude 4.5 models and earlier, which covers Claude Opus 4.5, a Messages API streaming request cut off by network issues, timeouts or other errors can be resumed from the point of interruption. The benefit is that the entire response isn't processed a second time.

To resume, save the content that arrived, use it as the beginning of a new assistant message in a fresh request, and stream the rest. You can resume from the most recent text block, but tool use and thinking blocks cannot be partially recovered. Streams with structured outputs or strict tools are an exception: throw the partial output away and send the request again.